The `assistant-ui/` quickstart for Claude Managed Agents, a spreadsheet analyst in a browser chat, gives tools their own cards in the conversation. Calls to `bash` appear as a terminal, `web_search` as source cards, `edit` as a diff, and the client-executed `show_chart` as a chart. Bash is set to `always_ask`, which means every command parks the session and renders an Allow/Deny gate inline. That gate survives a page reload.